Step 5 of the clinical-trial-protocol skill in the anthropics/healthcare GitHub repository concatenates three section files into a complete trial protocol and preserves all three of them. The preserved files are `waypoints/02_protocol_foundation.md`, which holds Sections 1-6; `waypoints/03_protocol_intervention.md`, which holds Sections 7-8; and `waypoints/04_protocol_operations.md`, which holds Sections 9-12. They remain alongside the combined output, `waypoints/protocol_complete.md`.